**Why does `max_iterations` never trip in my Ruby Claude tool runner when I keep answering tool calls myself?**

Turns you take over aren't counted. In the Ruby SDK's tool runner (beta), `max_iterations` bounds the loop, but it ignores turns in which you deny the calls and supply the results. You make that take-over inside `each_message`:

```ruby
runner.feed_messages(
  { role: "assistant", content: message.content },
  { role: "user", content: tool_results }
)
```

With a `tool_result` for every call in `tool_results`, this does stop the tool function from running. The missing piece is a limit of your own: keep a counter, increase it each time you call `feed_messages`, and end the run once it reaches the maximum you chose.